**Do the two Google Cloud and two Bedrock variants all count as stable?**

*I noticed Claude comes in more than one flavor on both AWS and Google Cloud. Is the Messages API stable on each, or only on some?*

All of them are covered. The Messages API has stable status on seven platforms in total:

| Platform | Status |
| --- | --- |
| Claude API | stable |
| Claude Platform on AWS | stable |
| Amazon Bedrock | stable |
| Amazon Bedrock (bedrock-runtime) | stable |
| Claude Models on Google Cloud (Anthropic managed) | stable |
| Claude Models on Google Cloud (Google managed) | stable |
| Microsoft Foundry | stable |

On AWS that means both Bedrock entries plus Claude Platform on AWS. On Google Cloud, the Anthropic-managed and Google-managed options share the same status.